**Blocks that a replay resends unaltered**

When the SDK thread helper rebuilds a message thread (a beta feature of Claude's Messages API) by uploading the full conversation again, earlier turns lose their `cache_control` breakpoints. For calls made with async tools, two block types go out in the form that the developer first gave them. One is a later block for a call that was reported as running. The other is the earlier report itself, a `tool_result` block with `status: "running"`.